**We need to migrate to a fresh S3 bucket. Will data spill into Anthropic's storage mid-migration?**

Not from the move itself, provided you do it in one step. In Enterprise Frontier Safeguards (EFS, in beta), moving a workspace between two customer-owned Amazon S3 buckets in one Claude Console save or one Admin API request doesn't by itself send new data to Anthropic-managed storage. Detaching the old bucket first is the risk, since new Sealed Safety Data can then go to Anthropic-managed storage.

The move doesn't take effect right away, so new Sealed Safety Data can still reach the old bucket for a while. Keep that bucket and Anthropic's access to it. A move off EFS is delayed as well, and the same advice holds.